# How to find the files referenced by a deployment's initial events

A deployment in Claude Managed Agents is a configured instance of an agent. These steps use the `anthropic_beta_deployment` data source of the Anthropic Terraform provider (`anthropics/anthropic`, public beta) to locate file references in what each session first receives.

1. **Open `initial_events`.** This read-only list holds the events sent to every session immediately after creation. Its nested schema consists of `system_message`, `user_define_outcome` and `user_message`.

2. **Check the rubric.** Under `user_define_outcome`, the `rubric` explains how the outcome is graded, as either text or a file reference. The ID of a rubric file is in `rubric.file.file_id`. A rubric given as text has its content in `rubric.text.content` instead.

3. **Check documents in the user message.** The `source` of a `document` block has four attributes: `base64`, `file`, `text` and `url`. The `file` attribute holds `file_id`, the ID of a previously uploaded file. The `text` attribute keeps plain text in `data`, and the `url` attribute keeps the address of the document to fetch in `url`.

4. **Check images in the user message.** An `image` block has only a `source`, and that lists `base64`, `file` and `url`. Look under `file` here too. There is no `text` attribute for an image, unlike for a document.

The three places to inspect are these:

```text
initial_events.user_define_outcome.rubric.file
initial_events.user_message.content.document.source.file
initial_events.user_message.content.image.source.file
```

Every attribute on these paths is read-only, so the data source reports the references without changing them.